# Code review: a pipeline script for the Claude Desktop configuration

This script was submitted to sync a Claude Desktop deployment's configuration through the Admin API. It has several defects.

```bash
# As submitted (do not use)
URL=https://api.anthropic.com/v1/organizations/desktop_config
curl -sS --fail "$URL" -H "x-api-key: $ANTHROPIC_ADMIN_KEY" \
  -H "anthropic-version: 2023-06-01" -o live.json
[ "$(jq -r .checksum live.json)" = "$(jq -r .checksum desktop-config.json)" ] || echo "changed"
curl -sS --fail -X POST "$URL" -H "x-api-key: $ANTHROPIC_ADMIN_KEY" \
  -H "anthropic-version: 2023-06-01" -H "content-type: application/json" \
  -d @desktop-config.json
```

**1. The change check uses the wrong field.** `checksum` digests only `config` and `group_settings` as returned. It omits `status`, the field that says whether the configuration is `active` or `disabled`. Compare `version` instead, the integer that goes up on every change.

**2. The POST body will be rejected.** `desktop-config.json` is a saved read response, so it contains `version`, `checksum`, and `updated_at`. Any of these in a write produces `400`. The endpoint takes only `config`, `status`, `group_settings`, and `expected_version`. Keep the first three complete, including parts that didn't change, because the write replaces the whole document.

**3. Nothing guards against concurrent edits.** With no `expected_version`, whoever writes last wins. Send the `version` that was read (`0` when nothing has been saved), and the server answers `409` if someone changed the configuration after that read. One command fixes points 2 and 3, and the script should then post `@update.json`:

```bash
jq -e 'select(.version != null) | {config, status, group_settings, expected_version: .version}' \
  desktop-config.json > update.json
```

**4. Error text is thrown away.** `--fail` discards the error message. Use `--fail-with-body` if the build machine has curl 7.76 or later, and keep `--fail` only for older versions.